**Q: My understanding is that the `tres-upload-tx-header-validation` skill walks me through the whole TRES upload and checks the amounts in each row. Correct?**

No, its scope is smaller than that. The `tres-upload-tx-header-validation` skill, from the TRES Finance plugin for Claude Code, covers only the header naming convention. It does not cover row values, so amounts are outside its scope, and it does not cover the upload workflow either. Use it when you are building, fixing or validating the header row of a TRES manual transaction or sub-transaction upload CSV. It is especially meant for the moment after an upload has failed with the error "Missing required column(s): ...", which TRES Finance returns when the header names are wrong.